At a newspaper, the night desk depends on Claude near deadline. The developer of the paper's prompt checker wrapped all her code in a catch-all that answers "allow" on any exception, then realized it does nothing if the machine itself goes down.

Inference hooks, available to Claude Enterprise organizations, settle that case with the organization's failure handling setting. It applies when the AI security server (the HTTPS service that returns verdicts) is unreachable, returns an error, or doesn't respond within the verdict timeout, which is 5 seconds by default. The setting has two outcomes. One blocks the request. The other allows it to proceed without inspection, which keeps the night desk working but leaves those prompts unchecked. Changing it is part of configuring Inference hooks, which requires the `organization:manage` permission held only by the Owner and Primary owner roles.